**Troubleshooting: a cost estimator overstates cache reads for Claude Mythos 5.1**

*What you see.* An internal Python script predicts $200 for 200 million cache-read tokens on Claude Mythos 5.1, the model limited to organizations verified through Anthropic's verification programs. The correct figure is $50.

```python
INPUT_PER_MTOK = 10.00
CACHE_READ_SHARE = 0.10  # applied to every model

print(200 * INPUT_PER_MTOK * CACHE_READ_SHARE)  # 200.0
```

*Cause.* A cache read is a read from the prompt cache, billed as a share of the model's base input price, and that share differs by model. It is 10% on many models, 5% on Claude Opus 5.6, Claude Opus 5.5, Claude Sonnet 5.6 and Claude Sonnet 5.5, and 2.5% on Claude Mythos 5.1, which gives $0.25 per million tokens (MTok).

*Fix.* Store a rate for each model:

```python
CACHE_READ_PER_MTOK = {"claude-mythos-5-1": 0.25}

print(200 * CACHE_READ_PER_MTOK["claude-mythos-5-1"])  # 50.0
```

Copy the values for further models from https://platform.claude.com/docs/en/about-claude/pricing. That Claude Platform Pricing page lists the prompt caching rates, and because it is Claude's full price list, it carries the batch discounts too. If the script also estimates Batch API work, note that Claude Mythos 5.1 gets 50% off both input and output there.

*If the lookup misses.* The dictionary is keyed by model ID, and the ID varies by platform. The Claude API uses `claude-mythos-5-1`, Amazon Bedrock uses `anthropic.claude-mythos-5-1`, and Amazon Bedrock (bedrock-runtime) uses `global.anthropic.claude-mythos-5-1`. Before choosing keys for other models, read "Model IDs and versioning" at https://platform.claude.com/docs/en/about-claude/models/model-ids-and-versions, which explains model IDs along with aliases and pinned snapshots.